Sending a chat message in the Zoom Video SDK for Web takes `client.getChatClient().send(message)`, and sending a command takes `client.getCommandClient().send(text)`. A recording begins with `client.getRecordingClient().startCloudRecording()`, and transcription begins with `client.getLiveTranscriptionClient().startLiveTranscription()`. In all four cases the code first fetches a dedicated object from `client`, the `VideoClient`, and then calls a method on that object. The singleton hierarchy guide in the Zoom plugin calls these objects feature clients.